# Who does what: three risk workflows compared

Anthropic's guide "The AI investment firm" describes several middle-office risk workflows in which the firm's systems and an AI agent each have a distinct part. The table compares three of them.

| Workflow | The firm's systems | Claude or the agent | Where the work goes |
|---|---|---|---|
| Limit breaches | A program checks positions against each risk limit and flags any breach or near-breach. | Claude finds the trades behind each flag, gives a first view of its seriousness and drafts the escalation. | The risk manager reviews the escalation. |
| Stress scenarios | The firm's risk engine runs each scenario. | Agents propose new coherent scenarios, put each one through the engine and explain which positions drive the P&L (profit and loss). | Risk committees review the scenarios. |
| Model validation | The firm's documentation and code are the material under comparison. | Claude Code, with read-only access, reproduces model results and compares the documentation against the code. | The work is done for validation reports. |

In the breach workflow, detection belongs to the program, and Claude's work starts once a flag exists. In the stress workflow, the committees look at the agents' proposals next to the standard set of scenarios, which replays past market events. In the validation workflow, the guide specifies that Claude Code's access is read-only.

The guide's stated outcome for risk management also centers on human review. Risk managers read the drafted commentary before signing off, and they can follow each explanation back to the data as it stood that morning.